The `url` field of a URL mode elicitation request is the only place in Model Context Protocol (MCP) elicitation where a client should render a clickable link, according to the 2026-07-28 specification. Clients SHOULD NOT make URLs clickable in any other field of an elicitation request. Even the `url` field stays subject to the rules on showing the full URL, obtaining explicit user consent and opening it securely. On the server side, URLs intended to be clickable SHOULD NOT appear in any field of a form mode request, the mode that collects structured data.